**Q: `docker *` is in my Claude Code `sandbox.excludedCommands`, yet `/usr/local/bin/docker ps` and `make up` both run inside the sandbox. They end up calling Docker, so what gives?**

The way a command is invoked matters. `sandbox.excludedCommands` lists patterns to run outside the Bash sandbox, but Claude Code can keep a call sandboxed when it has certain shapes, including these:

* It uses a full path or a `make` target, like your `/usr/local/bin/docker ps` and `make up` under a `docker *` entry.
* It starts with `sudo`, `eval`, `xargs`, or `unshare`.
* Its command name comes from a variable.

These aren't the only shapes. Directory changes, subshells, and redirections to a file are among the others that can keep a call sandboxed.